# Getting a Data File into a Claude Managed Agents Session (Python)

A Claude Managed Agents session works on files that it can reach at a path in its environment. Supplying one from the Python SDK takes two calls: an upload, which stores the file and returns an ID, and a session creation call, which mounts that stored file at a path you choose. Both calls live under the SDK's `client.beta` namespace.

**Step 1: upload.** Open the local file in binary mode and hand the file object to `client.beta.files.upload`. Keep the returned object, because its `id` is the reference that the session uses.

**Step 2: mount.** Pass a `resources` list to `client.beta.sessions.create`, next to `agent` and `environment_id`. A file resource has three keys: `type` set to `"file"`, the `file_id` from the upload, and a `mount_path`.

```python
with open("data.csv", "rb") as f:
    file = client.beta.files.upload(file=f)

session = client.beta.sessions.create(
    agent={"type": "agent", "id": agent.id, "version": agent.version},
    environment_id=environment.id,
    async_tools={"type": "enabled"},
    resources=[{"type": "file", "file_id": file.id, "mount_path": "/data.csv"}],
)
```

Here `agent` and `environment` are objects created earlier with `client.beta.agents.create` and `client.beta.environments.create`.

**A consequence for later.** Mounted inputs show up again when you list the session's files. A call to `client.beta.files.list(scope_id=session.id, betas=["managed-agents-2026-04-01"])` returns the files you mounted together with what the agent produced. A script that collects results therefore checks `f.downloadable` on each entry and moves on when it is false, which keeps the mounted `data.csv` out of the download loop.